**`client.Beta.Bedrock.Sessions.List` and its page type**

`client.Beta.Bedrock.Sessions.List` is a beta method of the Anthropic Go SDK that takes `anthropic.BetaBedrockSessionListParams` and calls GET /v1/sessions. Its result is a `*pagination.BidirectionalPageCursor[anthropic.BetaManagedAgentsBedrockSessionListItem]`. That pagination type differs from the one used nearby: the `List` methods for Bedrock agents, agent versions, session events, threads, thread events and memory stores all return `*pagination.PageCursor`.

```go
client.Beta.Bedrock.Sessions.List(ctx context.Context, params anthropic.BetaBedrockSessionListParams) (*pagination.BidirectionalPageCursor[anthropic.BetaManagedAgentsBedrockSessionListItem], error)
```